In a multiagent session of Claude Managed Agents (beta), the vaults referenced at creation supply credentials to every thread. A vault is the set of third-party credentials stored for an end user, attached through the session's `vault_ids` list. For MCP servers, each agent's own definition matters: an agent that declares the server matching a stored credential authenticates to it with that credential.